A backend developer at a veterinary clinic chain wrote a quick token check for his gateway. It compares the token's audience to a plain string, `https://Records.example.com/`, and every request from Claude fails.

Tokens that Claude Tag's federated agent access sends to a gateway carry the audience in the `aud` claim, and that claim is a JSON array with one element. The element is the gateway address exactly as the console stored it: `https://` plus the lowercase host, with no path and no trailing slash. For his gateway, the claim looks like this:

```json
"aud": ["https://records.example.com"]
```

His check has three faults: the capital letter, the trailing slash, and treating an array as a string. He should set the expected address through his token library's audience option rather than compare the raw claim himself.